One clarifying question is what Claude is told to ask when a proposed AI practice is described vaguely; a long intake is ruled out so that the check stays fast. From the description, Claude identifies which AI system or capability is being introduced, its function (assistive, automated decisions or content generation), the people affected, the vendor or model involved, the presence of human review, whether AI involvement is disclosed to affected parties, and any data going to a vendor unexpectedly. These instructions govern direct query mode in policy-monitor, a skill of the ai-governance-legal plugin (anthropics/claude-for-legal).